Specialist reviewers, a question judge, a git guard and a work memo come together in a single Claude marketplace plugin, according to that plugin's listing on claude.com. All four are included in addition to its headline job of picking a Claude model and effort for every subagent. The plugin that bundles them is Abo Fles.